Getting an item from counsel's running log into a matter's fact timeline takes a manual step: counsel pastes it in. Without that step, entries in `history.md` (the log) are not carried into `chronology.md` (the advocacy-facing timeline), because separation is the default. This rule comes from the /chronology skill, which is part of the litigation-legal plugin for in-house litigation counsel in Anthropic's GitHub repository anthropics/claude-for-legal.